**If I upload a custom Skill through the Claude API, is it private to me until I share it?**

It isn't private to you. On the Claude API, custom Agent Skills (your own packages of instructions and resources, uploaded through the `/v1/skills` endpoints) are shared workspace-wide. Every member of the workspace can access a Skill once it's uploaded, so a teammate in your workspace doesn't need to upload a second copy to use it. Write the Skill's files with that audience in mind. This sharing covers the API only: the same Skill doesn't become available on claude.ai or in Claude Code, because custom Skills don't sync across surfaces.